A cleanup script for Claude Managed Agents (beta) can remove an environment only when zero sessions reference it. For an environment that sessions still use, archiving is available: it becomes read-only and those sessions continue. For an unreferenced one, the Anthropic Go SDK call takes the context, the environment ID and empty params, and is named `client.Beta.Environments.Delete`.

```go
// Only if no sessions reference this environment
if _, err := client.Beta.Environments.Delete(ctx, environment.ID, anthropic.BetaEnvironmentDeleteParams{}); err != nil {
    panic(err)
}
```